A pilot with AI agents went well in one office, and now a chief information officer at a multinational manufacturer is being asked to extend it to every region. Before approving the rollout, he wants a clearer picture of what large companies run into when they move beyond a small trial.

"How Anthropic and Asana transform work at scale with AI agents," an on-demand webinar on claude.com, has a topic called "Enterprise deployment realities." It spans three areas: infrastructure resilience, compliance pathways, and scaling considerations for global organizations. A company operating across many regions is the kind of organization that the scaling material addresses. Tony Chang, AI Studio Product Lead at Asana, and Janak Sevak of Applied AI at Anthropic are the featured speakers. The CIO can watch the webinar and use those three areas to organize his questions about the rollout.